A freelance developer is asked to make a client's internal tool post into Zoom chat so that the messages come from the employee's own account. She wants to know the order of the steps before quoting the job.

Sending as a real authenticated user is the job of the Zoom Team Chat API, which uses User OAuth (`authorization_code`) and the `/v2/chat/users/...` endpoint family. The Zoom plugin's `build-zoom-team-chat-app` skill gives a six-step getting-started checklist for it:

1. Read the API Selection Guide.
2. Complete Environment Setup.
3. Obtain the Client ID and Client Secret.
4. Add the required scopes.
5. Implement the OAuth flow.
6. Send a first message.

The selection guide comes first for a reason that the skill marks as critical: choosing the wrong type early, user versus bot, makes authentication, scopes and endpoints all mismatch, and the implementation fails.